Two, then one, then zero: that is how embedded scaffolds taper on a below-level ELA (English language arts) worksheet under Anthropic's `k12-lesson-differentiation` skill. The first task is scaffolded with as many as two supports, the second is guided with at most one, and from the third onward students work independently with none. An exit ticket serves as the mastery check and carries zero or one. The pattern applies a wider principle, that demand rises across every tier's tasks, which is rule R7, Within-level progressive scaffolding.